**Questions about writing prompts for a research lead and its worker**

These answers concern Claude Managed Agents (beta) multiagent sessions in which a lead agent on `claude-opus-5-6` delegates reading to a worker agent on `claude-haiku-5-5`.

*What belongs in the worker's `description`?*
It states what the agent is and how to brief it. For a worker named "Web researcher":

```python
description="Fast, low-cost, read-only researcher. Give it one well-scoped question; it searches, reads, and reports findings with sources."
```

*How broad should the worker's `system` prompt be?*
Keep it narrow. It tells the worker to answer exactly the question it was given, to search and read as much as needed, and to report concise findings with a source URL or file path for every claim.

*Which setting backs up the words "read-only"?*
The tool configuration does. On `agent_toolset_20260401`, `default_config` disables everything, and only `read`, `glob`, `grep`, `web_fetch` and `web_search` are enabled.

*How does the lead's prompt refer to the worker?*
It uses the worker's name. The prompt directs the lead to hand every independent, reading-heavy question to Web researcher, with one self-contained task per spawn and several spawns in parallel. A spawn starts a thread that has its own context window.

*What if the questions outnumber what a few spawns can cover?*
The same prompt tells the lead to start a workflow run that gives each question to Web researcher. A run copes with work of many pieces, such as hundreds of documents, better than a roster of subagents does.

*What should the lead never be told to hand off?*
Verification and the final synthesis stay with the lead. Its own toolset enables `web_fetch` and `web_search` in `configs` so that it can check sources directly, and it spawns a copy of itself only for a sub-analysis that needs its full capability.